One part of a request to Claude matters more than any other, because it sets the stage for the rest of the prompt and can dramatically improve results when it is written well. That part is the first line. In a meal plan example from Claude Academy's course on Claude with Google Cloud's Vertex AI, restructuring this opening line alone moved the evaluation score from 2.32 to 3.92.